The Brave (AppleScript) extension for Claude carries its mechanism in its name. It controls Brave Browser programmatically, and it does so through Brave's AppleScript API. That API is the route by which the extension gives Claude tab management, navigation, page content reading and browser automation in Brave.